Claude Mythos 5 is the same model as Claude Fable 5, and the two share their specifications and pricing. What sets the Mythos name apart is its purpose: Anthropic offers Claude Mythos 5 for defensive cybersecurity work, to organizations verified through its verification programs. Anthropic describes Claude Mythos 5 as the "most capable model for cybersecurity and biology research."